**How long until an old session's transcript expires in Claude Managed Agents? I want to time my cleanup job around it.**

There is no expiry to plan around: a session's transcript persists until you delete it. In Claude Managed Agents (beta), a session is a running agent instance, and it is a stateful resource whose conversation history is stored server-side. Control stays with you, because sessions can be deleted through the API at any time, so the cleanup job can run on whatever schedule suits you. Have the job handle uploaded files too, since any files you uploaded are deleted separately from sessions.